**Briefing for clinical professors: supervising through the communications log**

*Subject:* the /client-comms-log skill in the legal-clinic plugin (Claude for Law School Clinics), from Anthropic's anthropics/claude-for-legal repository.

**Why it matters to supervisors.** Of the four purposes the skill gives for the log (malpractice defense, continuity at handoff, supervision visibility and file retention), two bear directly on the professor. The skill observes that clinical professors carry professional liability on student work and says contemporaneous records protect them: when a client says "no one ever told me" something, a dated entry showing otherwise answers the claim. It also argues that a log reveals what a single student might not flag, such as five unreturned voicemails over six weeks.

**The supervision tool.** The `--patterns` flag scans a case's log for five concerns.

- *Unanswered communications.* The client called or emailed some number of times and no response entry follows.
- *Missed follow-up.* An action item has a follow-up due date and no later entry resolves it.
- *Language or accommodation issues.* Where the client's language is noted as non-English, the scan checks whether outgoing communications have been in that language.
- *Escalation.* The client's tone shifts toward frustration or distress across entries.
- *Gaps.* An active case has long stretches with no contact.

Professors who run `--patterns` across their cases can see which students might need support.

**How entries get in.** Claude is told to show the user each formatted entry and request confirmation before writing it. The skill's stated reasoning is that "Clinic records should be reviewed before they're written, not after."

**A limit.** The skill does not enforce log discipline. If a student does not log a call, the skill cannot know about it.